"Edit my playbook", "tune my config", "update my profile", "change my [thing]" and the single word "customize" are the requests that point to one particular skill in Anthropic's claude-for-legal repository. A user of the Commercial Counsel plugin who says something like this wants to alter part of an existing contracts practice profile. The skill intended for those requests is `customize` in the commercial-legal plugin, typed as `/commercial-legal:customize`.